Callum maintains the pipeline that builds machine images for his company's Claude Code self-hosted runners. He wants his wrapper to tell an open network path apart from a test that never started.

The egress check script, `egress-check.sh`, gives him that through its exit status. It tests the egress rule on runners behind the self-hosted Agent Proxy (public beta) and prints one `PASS` or `FAIL` line per check:

```bash
status=0
result() { echo "$1 $2"; [ "$1" = PASS ] || status=1; }
```

Exit status 0 means every check passed, and 1 means at least one failed. Status 2 marks a setup problem, such as an unset value or a missing program, and the script stops before its checks. The rule passes when each line starts with `PASS` and the script exits 0. In the control run outside the rule, `FAIL` is expected on lines ending in `connects` or `answers`.